**Q: What can I actually configure per Slack channel through the Claude Tag API? And how long can the prompt be?**

The `settings` object in the Claude Tag API (beta, Claude Enterprise plans) takes six fields:

- `enabled`: whether Claude is on, `true` or `false`.
- `instructions`: guidance that Claude reads in every session, with a limit of 8,192 characters.
- `model`: the model that new sessions start on.
- `environment_id`: the environment that sessions run in.
- `guest_policy`: what Claude does while a Slack guest is in the channel, and in channels shared with another company.
- `reply_mode`: when Claude replies.

Some values aren't available in every channel or organization.